**Abort pressed on a survey that was already frozen**

A drone-mapping company processes aerial surveys with Claude Managed Agents, using dynamic workflow runs inside a multiagent session. A field manager sees that everything has stalled at the spending limit and presses Abort, which calls the TypeScript SDK:

```ts
await client.beta.sessions.events.send(sessionId, {
  events: [{ type: 'user.interrupt' }],
});
```

The call succeeds, but nothing changes. When all threads of a session are paused at the budget cap, `user.interrupt` is accepted and ignored. It is never persisted, so `GET /v1/sessions/{id}/events` will not list it. It also ends none of the open workflow runs, since the budget has already paused them.

The app should not label the survey as aborted on the strength of that successful call. The work remains paused, and it resumes if the session's budget is later raised above the consumed list cost or removed.